Both Managed Agents and the Messages API can use an MCP server that sits behind a tunnel. A developer who has deployed the tunnel stack, for example with Docker Compose on a VM, may attach the tunneled upstream server to a Managed Agent or to the Messages API. The feature that provides this path is MCP tunnels on Claude Platform, which is in research preview.